**Worked Example: Mixed Audio for a Headless Zoom Video SDK Bot**

Suppose a Linux bot with no physical audio devices should join a Zoom Video SDK session and process the mixed audio. The bot example in the partner-built Zoom plugin, found in anthropics/knowledge-work-plugins, supplies each piece.

Memory mode is settled at initialization. The plugin's Linux guide says to always use heap mode for raw data, so `audioRawDataMemoryMode`, `videoRawDataMemoryMode` and `shareRawDataMemoryMode` on `ZoomVideoSDKInitParams` are all set to `ZoomVideoSDKRawDataMemoryModeHeap`.

Next comes the choice among four virtual devices, the interfaces for custom media. `IZoomVideoSDKVirtualAudioMic`, `IZoomVideoSDKVideoSource` and `IZoomVideoSDKShareSource` send custom audio, video and share respectively. `IZoomVideoSDKVirtualAudioSpeaker` receives audio in headless setups, which is this bot's case. Any virtual device has to be assigned before the session is joined.

The `ZoomVideoSDKSessionContext` therefore carries the speaker along with `sessionName`, `userName` and a JWT `token`:

```cpp
ctx.audioOption.connect = true;
ctx.audioOption.mute = false;
ctx.videoOption.localVideoOn = false;
ctx.virtualAudioSpeaker = new VirtualSpeaker();

IZoomVideoSDKSession* session = sdk->joinSession(ctx);
```

The remaining work happens in the delegate, the class derived from `IZoomVideoSDKDelegate` that receives SDK callbacks. After the join, it starts audio through the audio helper and subscribes in order to enable raw audio callbacks. Each block of mixed audio then exposes its buffer, length and sample rate.

```cpp
void onSessionJoin() override {
    IZoomVideoSDKAudioHelper* audio = video_sdk_obj->getAudioHelper();
    audio->startAudio();
    audio->subscribe();  // For raw audio callbacks
}

void onMixedAudioRawDataReceived(AudioRawData* data) override {
    char* buffer = data->GetBuffer();
    unsigned int len = data->GetBufferLen();
    unsigned int sampleRate = data->GetSampleRate();
}
```